`.addConfig(...)` on the `BetaManagedAgentsAgentToolset20260401Params` builder is where Java code switches off the web tools of a Claude Managed Agents (beta) agent. One call takes a `BetaManagedAgentsWebFetchToolConfigParams` for `web_fetch`, and another takes a `BetaManagedAgentsWebSearchToolConfigParams` for `web_search`, each built with `.enabled(false)`. Passing `true` to `.enabled(...)` turns the tool on, which is appropriate only if the described job needs the web.

```java
var toolset = BetaManagedAgentsAgentToolset20260401Params.builder()
    .addConfig(BetaManagedAgentsWebFetchToolConfigParams.builder().enabled(false).build())
    .addConfig(BetaManagedAgentsWebSearchToolConfigParams.builder().enabled(false).build())
    .build();
```